A helpdesk manager planned to move 300 employees from typing a code on a website to signing in through their browser, and she feared a morning of login tickets. The company uses Claude Desktop on 3P with Microsoft Foundry and in-app Entra ID sign-in.

The change is made by setting `inferenceFoundryAuthFlow` from `device-code` to `browser`. Both flows store the same refresh token against the same app registration, so switching between them does not itself prompt users to sign in again. Claude Desktop keeps that refresh token encrypted with the operating system's secure storage: Keychain on macOS and DPAPI on Windows. Before switching, she should register `http://127.0.0.1/callback` under **Mobile and desktop applications**. Users see a **Sign in again** prompt when the stored refresh token expires or is revoked.